**Runbook: moving Azure's built-in PgBouncer to session mode before self-hosted Claude Managed Agents 0.20.0 on Kubernetes**

Use this runbook when your servers reach the database through PgBouncer, a connection pooler, in transaction mode. Azure's built-in PgBouncer counts. Release 0.20.0 in transaction mode requires PgBouncer 1.26 or later, and an older PgBouncer can cause agents' sessions to end permanently. Upgrading PgBouncer first doesn't solve this, since the old release can stall behind 1.26 or later. The way through is to be out of transaction mode before the upgrade starts.

1. **Pick a quiet time.** Requests can fail during the switch.
2. **Make room for connections.** Each Kubernetes server needs 58 connections allowed in the database and in any pool, so three servers need 174. (The figure for Docker Compose is 29 per server.)
3. **Change the mode.** In the provider's settings, set `pool_mode` to `session`. Look for overrides on your database or user and change those as well.
4. **Restart the servers immediately.** The provider manages this PgBouncer, so you restart your own side:

   ```bash
   kubectl -n cma-server rollout restart deployment -l anthropic.com/role=server
   ```

   When PgBouncer's mode changes without a restart, some API requests fail, and sessions can go silent for several minutes unless the servers restart. The same command applies after you reload a PgBouncer that you run yourself. The alternative for a self-run PgBouncer is to stop it with its `SHUTDOWN` command and start it again.
5. **Verify.** Let the restart complete, then start a session to confirm that the servers work.

Stay in session mode until you're certain that 0.20.0 is staying. At that point, transaction mode is an option again on PgBouncer 1.26 or later.